**Decision guide: does your task match the LaunchNotes plugin?**

The marketplace listing for the LaunchNotes plugin names three tasks, so you can judge the fit by checking your need against each one.

*Do you have an announcement to write?* According to the listing, the plugin lets you draft your announcements.

*Do you have feedback that should shape a roadmap?* The listing says that the plugin turns feedback into roadmap items.

*Do you want to look back at how a launch went?* The third task in the listing is to "recap how your launches land".

*Does it matter that the results sound like you?* The description ends its list of tasks with the words "in your own voice".

*Where do you want to do this work?* The plugin exists to bring LaunchNotes into your AI assistant, so it suits someone who wants to handle these tasks from there.

If one or more of the three tasks matches your need, you can find the plugin in the Claude plugin marketplace at claude.com/marketplace/plugins/launchnotes, where LaunchNotes is marked as "Anthropic verified".